**Q: We've run a dozen small AI pilots at my company and the results are fine but not exciting. Does Anthropic's enterprise guide say where the big gains come from?**

It does. Chapter 05 of Anthropic's Enterprise AI Transformation Guide, titled "Building an AI-first enterprise: real-world examples from Anthropic," addresses companies trying to move beyond AI experimentation and into building AI-native operations. Anthropic's argument there is that the most dramatic gains do not come from isolated use cases. They come from reimagining entire workflows around what AI can do. Anthropic points to its own operations as the example, saying it has transformed how it works by integrating Claude throughout the company, and the chapter describes teams including Engineering, Revenue Operations, Sales, Marketing, Finance and Human Resources.